**Our company's information is scattered over many apps. What would Glean do for us, and is it only for looking things up?**

Glean connects company knowledge and workflows across systems, and it does more than lookup. According to Anthropic, it helps employees find answers and also complete multi-step tasks across connected apps. Glean is listed on Claude Marketplace, where teams find partner tools and services to help them get more from Claude. Anthropic announced it there on November 4, 2026 as one of the productivity apps, together with additions from Asana, monday and Zoom.